lead-finder and outreach-composer are prospecting skills in the Claude Small Business plugin, available on Pro, Max, Ultra, Team and Enterprise plans. lead-finder finds new prospects that look like the business's best customers, with the right person to contact at each. outreach-composer writes outreach and follow-up emails that sound like the user and are personalized to each prospect. Its default tools are Apollo or Clay, Gmail or Microsoft 365, HubSpot, and Intuit Mailchimp.